An old helper script at a property management firm reads Claude's reply with `response.content[0]`. After Tomasz pointed it at a newer model, the first item was sometimes not the answer. The cause is the shape of a Messages API response: `content` is a list of blocks, and current Claude models may put a thinking block ahead of the text. Code should therefore not index position zero.

The Claude Cookbook guide to retrieval augmented generation (published July 2, 2024), whose basic pipeline calls `claude-haiku-5-5` through the Anthropic Python SDK, uses a small helper:

```python
def get_text(response):
    return "".join(block.text for block in response.content if block.type == "text")
```

It keeps only the blocks whose `type` is `"text"` and joins them into one string. Tomasz replaces his index lookup with `get_text(response)`, and any leading thinking block is skipped.